**Tool-use helpers in the Anthropic SDKs**

The tool runner executes your tools when Claude calls them and returns the results to Claude. Memory tool helpers take care of the memory tool's interface and tool-use loop, leaving only the storage to your code. The tool runner compaction helper is a method that sends the compaction request, which asks Claude to summarize earlier messages, after the current turn and its tool calls finish. SDK middleware is a hook that runs your code ahead of each request and after each response is received. All four ship in the Anthropic SDKs.